DoorDash encourages people to produce written artifacts, meaning written records of their AI workflows, as much as possible. Co-founder Andy Fang explained why in an Office Hours conversation with Boris Cherny of Anthropic. Workflows can be discussed at an all-hands meeting or in a team Slack channel, but a written artifact is something he can share with the entire company, and agents can pick it up and learn from it. Fang acknowledged a limit: in an organization of DoorDash's size, the practice is hard to enforce uniformly.